**In-app browsing or system browser: how Zoom's Virtual Agent samples handle URLs**

A URL in Zoom's mobile Virtual Agent samples can be handled either by browsing inside the app or by the device's system browser. The partner-built Zoom plugin for Claude records this division in the samples validation of its virtual-agent skill, after checking zoom/virtual-assistant-android-sample and zoom/virtual-assistant-iOS-sample. The validation describes the pattern as a WebView URL policy, a WebView being the view that embeds web content in a native app.